**Linked billing spend cap: minimum and maximum**

An app's spend cap in Linked billing (beta, Claude Platform) is the monthly US dollar limit on what the app can bill a customer's Claude organization. The smallest value is $0 USD, and a cap of that size refuses every request. The Claude Console takes the amount in whole dollars. At the upper end, there is no practical maximum once the app is live, while other rules apply to caps before the app goes live.